**NT-namespace path rejection and the account email instruction in Claude Code 2.1.234**

Windows NT-namespace paths, written with `\??\`, are rejected by five kinds of file access as of Claude Code 2.1.234: remote file reads, session restore, CLAUDE.md includes, workflow scripts and file uploads. The changelog lists this as a security change that hardens the remaining pre-approval file accesses against the NTLM credential-leak vector. That release also began telling Claude to use the account email only to identify the user, and not to send it to unrelated services unless the user asks.